In-house lawyers, firm associates, and solo practitioners can all use the same Claude plugin for disputes work, because it adapts to each kind of practice. It helps with drafting briefs and demand letters, building chronologies, privilege logs, and claim charts, preparing for depositions, triaging subpoenas, handling legal holds, taking in matters, and tracking a portfolio. Anthropic lists this plugin for legal professionals as Litigation Legal.